**Reference: what the litigation-legal practice profile holds**

When a user runs `/litigation-legal:customize`, a skill in the litigation-legal plugin of Anthropic's claude-for-legal repository, Claude is told to present the practice profile as ten groups, each accompanied by a single line summarizing what is currently set. "OC" below stands for outside counsel.

| Group | What it records |
|---|---|
| Company / who you are | Name, industry, jurisdictions, stage, practice setting |
| Practice role | In-house counsel, outside counsel, solo or clinic |
| Side | Plaintiff, defense or mixed, plus posture nuances |
| Risk calibration | What rates as high, medium or low risk; escalation triggers |
| Landscape | Regular adversaries, friendly and unfriendly venues, judges to know, standing OC relationships |
| House style | Brief style, declaration format, demand letter template, deposition outline structure, legal hold template |
| Severity vocabulary map | Translation of severity labels between audiences |
| People | Matter leads, in-house team, outside counsel by matter type, escalation chain |
| Workflow | Matter workspaces, portfolio log, OC status cadence, legal hold refresh cadence |
| Integrations | Status of document storage, e-filing, calendar and Slack, and fallbacks |

Three rows need a little more explanation. The posture nuances under side refine the basic choice, and the skill's examples are class action defense, regulatory enforcement defense and commercial plaintiff. Risk calibration applies its three levels to an inbound demand, a subpoena or a new matter. The severity vocabulary map spans three kinds of output: those for the client, those for internal use and those facing the court.

Outside counsel shows up in several places with different meanings. It is one possible practice role for the user, a set of standing relationships in landscape, a roster by matter type in people, and the subject of a status cadence in workflow.